**Decision Guide: Does the CrowdStrike Falcon Fusion Plugin Cover the Task?**

CrowdStrike Falcon Fusion, a Claude marketplace plugin, provides skills for authoring, deploying and executing Falcon Fusion workflows. The cases below match common needs to what its listing says the plugin handles.

**The task spans more than writing a workflow.** Five specialized skills cover the whole lifecycle: orchestration, authoring, deployment, execution, and lookup file management. The plugin's features run from live action discovery and YAML authoring with schema validation through workflow import and release to execution monitoring.

**The workflow must call an outside service.** The plugin handles HTTP actions that call external APIs, and it uses credential config references for them. The listing names VirusTotal, Slack and PagerDuty as such APIs.

**A step needs custom code.** Inline Python scripts are supported, and they run directly in the workflow engine.

**The workflow must query events.** The plugin handles schemaless event queries, which are written using CQL/FQL.

**Steps repeat or depend on a condition.** Loop and conditional patterns are among the concerns that the plugin covers.

**Threat hunting needs enrichment data.** The plugin works with Falcon Next-Gen SIEM lookup files, which enrich threat hunting through CQL match() queries. Lookup file management is also one of the five skills.

The listing groups HTTP actions, inline Python, event queries, loops and conditionals, and lookup file enrichment under the label "adjacent concerns", which the plugin handles in addition to building workflows. The plugin's page is at claude.com/marketplace/plugins/crowdstrike-falcon-fusion.